**Q: Still on Python 3.9. Can I install v1 of the Anthropic Python SDK?**

No. Version 1 raised the minimum supported Python version from 3.9 to 3.10, so a project moving from a `0.x` release has to upgrade to Python 3.10 or later. With a supported interpreter in place, install v1 like this:

```sh
pip install --upgrade "anthropic>=1,<2"
```

The Python version is the only environment requirement that changed between `0.x` and v1. Pydantic v1 and Pydantic v2 both remain supported, so you can leave your Pydantic version where it is.